The QuickDesign CLI skill supports its segment 1 approval gate, the pause in which the user reviews the first segment of a video before Claude renders the rest, with a cost example. A 4-segment plan at about 250 credits per segment comes to about 1,000 credits. Automatically fanning out from a broken segment 1 burns about 750 credits that did not need to be spent. The gate does not compress in auto mode, which reduces friction for low-cost reversible work, because the spend multiplier is the same however patient the user is.